After a week of debugging, a game studio's developer no longer needs full prompts and responses in his traces. He deletes the line that turned them on and applies, yet they keep arriving.

This is how `traces.content_mode` works on `anthropic_beta_telemetry_destination`, the OpenTelemetry destination resource in the Anthropic Terraform provider (public beta). The argument takes `"metadata_only"` or `"content"`, and `content` adds model prompts, responses, and tool inputs and outputs to exported spans. When `content_mode` is removed from the Terraform configuration, the destination keeps its current value. His destination was set to `content`, so it keeps exporting content even though the default on create is `metadata_only`.

To go back, he sets the value explicitly and applies:

```terraform
traces = {
  content_mode = "metadata_only"
}
```